An online greeting-card designer is tested by an agent on `claude-opus-5`. The test harness crops captures to whichever panel looks relevant and adds an offset for the browser's title bar. Clicks drift by a different amount on each step.

The browser use tool (`browser_toolset_20260801`) declares no display dimensions. Claude Opus 5 infers the viewport size from the screenshots returned to it, so every screenshot should be the same size. Coordinates are pixels of a full-viewport `screenshot`, counted from the rendered page's top left corner. No desktop or window frame surrounds that space, so the title-bar offset has to go.

For a closer look at one panel there is the `zoom` member, which leaves the frame unchanged. Its `region` is given in full-viewport pixels, and so is any coordinate that Claude sends after seeing the zoomed image.